**`CLAUDE_CODE_SKIP_FOUNDRY_AUTH`**

`CLAUDE_CODE_SKIP_FOUNDRY_AUTH` skips Azure authentication for Microsoft Foundry in Claude Code. It is intended for a proxy or gateway that injects its own `Authorization` header. Claude Code sends requests without an Azure credential and preserves the `Authorization` header you supply, for example through `ANTHROPIC_CUSTOM_HEADERS`. The variable is ignored when either `ANTHROPIC_FOUNDRY_API_KEY` or `ANTHROPIC_FOUNDRY_AUTH_TOKEN` is set.